Console enablement and a negotiated agreement are the two routes to HIPAA-ready Claude API access, which lets an organization process protected health information (PHI) through supported features. With Console enablement, an eligible organization accepts Anthropic's standard Business Associate Agreement (BAA) directly in the Claude Console. This self-serve configuration isn't available to an organization that has a zero data retention (ZDR) arrangement. With the second route, an organization that requires a negotiated BAA works with its account team.